**Finding the matching bracket in a Claude Code prompt**

With vim-style editing enabled, Claude Code v2.1.301 or later can move the cursor from a parenthesis, square bracket or curly brace to its partner. You don't have to be positioned on a bracket first, because Claude Code then uses the next one on the current line as the starting point. The NORMAL mode key for this jump between `()`, `[]` or `{}` pairs is `%`.